**Q: Where did Anthropic actually run its Chartography tests? I pictured a bare Messages API script on a sample of the questions.**

The main runs used neither a sample nor a bare script. Chartography is Surge AI's 2026 chart-reading benchmark, and Anthropic measured the complete released set of 100 questions. It used its own implementation on Claude Managed Agents, in the standard cloud sandbox. Configurations with an advisor (a second model that the working model can consult) used the Managed Agents advisor.

Claude Opus 5 alone was measured on August 6 and 9, 2026, and Claude Opus 5.5 on September 20, 2026. The Messages API did appear once: the consult-rate comparison for the earlier pairings came from reruns there with a container tool set, August 10 to 11, 2026.